**Looking official is the wrong design goal**

Hoping to win trust quickly, the solo developer of a screenplay-revision app shrank her studio's logo to a footnote and modeled the home screen on Anthropic's own apps. Early users now ask whether Anthropic makes it.

Those questions point to a branding problem. The app is built on Claude Managed Agents, in beta, and a partner's product should maintain its own branding. It should not appear to be Claude Code, Claude Cowork, or any other Anthropic product, so the expectation reaches beyond those two named products.

She should restore the studio's name, logo, and visual style as the app's identity. A reference to Claude is optional and can use an allowed form, such as "{YourAgentName} Powered by Claude" if her agent already has a name. If she is unsure whether the revised screen complies, the Anthropic sales team takes branding compliance questions at https://www.anthropic.com/contact-sales.